The "needs your call" list in the ap-processor skill of Anthropic's small-business plugin holds the vendor bills that Claude does not code to an account automatically, each with a proposed code and a line of reasoning. The skill's coding rules tell Claude to keep this list short and specific. Their stated reason is practical: "an owner will answer four questions and will ignore forty."